**Haiku, Sonnet, Opus: does agent maturity differ by family?**

*We plan three agents in Claude Managed Agents, on `claude-haiku-5-5`, `claude-sonnet-5-6` and `claude-opus-5-6`. For release planning, which of those counts as beta and which doesn't?*

Mark all three as beta. Agent configurations in Claude Managed Agents are in beta on every model, so the value of an agent's required `model` field has no bearing on the status. That's true whether you pass the field as an ID string such as `"claude-opus-5-6"` or as an object that carries the `id` along with other settings. Each of your three agents also has the same header requirement: requests that work with agent configurations need the beta header `managed-agents-2026-04-01`.